A bookkeeping firm runs a reconciliation agent on Claude Managed Agents, with an accountant watching by day and nobody watching overnight. The Java developer searches the SDK for a ready-made function that decides whether a paused tool call may proceed.

That decision is the developer's code to write. The Anthropic Java SDK (under `client.beta()`) reports a paused call through the evaluated permission `ASK` and carries the answer in a tool confirmation event. A function such as `approve(event)` either asks a person or applies the application's own rule. When running unattended, it should deny the call.

```java
if (call.evaluatedPermission().equals(Optional.of(BetaManagedAgentsAgentEvaluatedPermission.ASK))) {
    boolean allow = approve(event); // your function
    client.beta().sessions().events().send(session.id(), EventSendParams.builder()
        .addEvent(BetaManagedAgentsUserToolConfirmationEventParams.builder()
            .toolUseId(call.id())
            .result(allow
                ? BetaManagedAgentsUserToolConfirmationEventParams.Result.ALLOW
                : BetaManagedAgentsUserToolConfirmationEventParams.Result.DENY)
            .build())
        .build());
}
```

Here `call` is the typed tool-use event. For this firm, `approve` prompts the accountant by day and returns false at night.